**Q: Claude's safety measures got in the way of something totally ordinary I was doing. Does Anthropic even want to hear about that, or only about cases where the model does something unsafe?**

Anthropic wants both. It welcomes reports of safety issues so that it can improve the safety and harmlessness of its Claude models, and it also asks to hear from you when its safety mechanisms cause user experience problems, which is your situation. Either kind of report goes to Anthropic by email. Write the report with enough detail for Anthropic to replicate the issue, so that someone reading it could reproduce what you ran into.